For a language-tutoring app that runs on AWS, a solo developer is preparing a cost write-up for a business partner. He has bookmarked what AWS says about prices, and his partner asks whether the company that makes the model has published anything on the matter too.

It has. The app uses Claude on Amazon Bedrock through the `bedrock-runtime` endpoint, which offers the `InvokeModel` and `Converse` APIs. Anthropic's own pricing details relevant to Claude on Amazon Bedrock appear under "Cloud platform pricing" in the Claude Platform documentation. That material comes in addition to two AWS resources: the Amazon Bedrock pricing page at https://aws.amazon.com/bedrock/pricing/ and the Bedrock pricing guide at https://docs.aws.amazon.com/bedrock/latest/userguide/bedrock-pricing.html. To answer his partner, the developer opens "Cloud platform pricing" for Anthropic's details and cites it in the write-up next to the two AWS links.